**Q: With the Claude API, must I replay every thinking block from earlier turns, or can I drop some?**

You can drop some, provided the ones you keep form a contiguous window of the original sequence. This rule applies to models with preserved thinking, including Claude Fable 5.1, Claude Mythos 5.1 and Claude Haiku 5.5, where the API validates replayed `thinking` blocks. Trimming from the front is fine, trimming from the back is fine, and so is doing both. Taking a block out of the middle, or reordering blocks, fails the block after the gap. If a conversation produced blocks A, B, C and D, keeping B and C works, while keeping A, C and D fails at C.